A client that requests a Model Context Protocol (MCP) prompt gets it back complete, with the values it supplied already sitting in the right places. The client's part is to provide the prompt name and the arguments. Those arguments are injected into the prompt function, and the component that runs that function and produces the filled-in prompt is the MCP server.